**Q: Our company reaches Claude through Amazon Bedrock. Can I still use the one-command installer for the GitHub Action?**

Quick setup isn't the route for you. The `/install-github-app` command in Claude Code works with the Claude API and with Claude subscriptions, and its credential choices reflect that: an API key or a long-lived subscription token.

If you use Amazon Bedrock, follow the separate setup titled "Use Claude Code GitHub Actions with cloud providers." The same goes for teams on Google Cloud's Agent Platform or Microsoft Foundry. All three providers are handled by that cloud provider setup for the Claude Code GitHub Action.